**Q: I've made the Workload Identity pool and a service account in Google Cloud. Now what do I actually store in GitHub so Claude Code's action can run through Agent Platform?**

Running the Claude Code GitHub Action through Google Cloud's Agent Platform takes two repository secrets:

- `GCP_WORKLOAD_IDENTITY_PROVIDER` holds the full resource name of the GitHub OIDC provider in your Workload Identity Pool.
- `GCP_SERVICE_ACCOUNT` holds the email address of the service account that the pool is allowed to impersonate.

Both go in the repository where the action runs. Neither value is a long-lived credential, because the workflow authenticates with the OpenID Connect (OIDC) token that GitHub issues to it. The `google-github-actions/auth@v2` step reads them like this:

```yaml
workload_identity_provider: ${{ secrets.GCP_WORKLOAD_IDENTITY_PROVIDER }}
service_account: ${{ secrets.GCP_SERVICE_ACCOUNT }}
```

A custom GitHub App adds two more secrets, `APP_ID` and `APP_PRIVATE_KEY`.